Yesterday Kwame, a student, completed his first lesson on anthropic.skilljar.com. Today he signed in to Claude Academy to bring it over, and the "Import your Skilljar progress" banner is nowhere to be found. Academy shows that banner only when course activity exists under the email of the signed-in Claude account, and activity from the old site can need up to two days to appear. Kwame confirms that both sites use the same email and waits. If two days pass with matching emails and the import option is still absent from both Your learning and Settings, his next step is the support messenger in the corner of the page.